A physicist wants to start a hard proof attempt at six in the evening and go home. Her worry is returning in the morning to find the run paused since seven, waiting for her to approve something after one helper crashed.

The `/math-proof:siege` skill of the math-proof Claude Code plugin addresses this in its instructions. It tells Claude that no user will answer during the session. Claude must never end its turn to ask how to proceed, wait for confirmation, or stop early because something went wrong. It is to keep going until the protocol is finished or one of the skill's rules says to stop, such as the rule for a judge step failing twice in a row. A subagent's error, interrupted result or empty reply is recorded in `index.md` / `state.md`, and the skill states that "one lost worker is normal".